**Q: Zoom Contact Center Smart Embed is just another name for the `zoomCampaignSdk` script embed, isn't it?**

It isn't. The `contact-center/web` skill in the partner-built Zoom plugin, found in Anthropic's knowledge-work-plugins repository, treats them as separate integration modes. It describes Smart Embed as an iframe plus a `postMessage` event contract, meaning an agreed set of events exchanged with the iframe through `postMessage`. The `zoomCampaignSdk` pattern appears under the external website embed mode, together with the video client initialization pattern. Smart Embed `postMessage` workflows are also named in the skill's description, and "contact center smart embed" is one of its trigger phrases.